The renewal-tracker skill, from the commercial-legal plugin in Anthropic's claude-for-legal repository, tells Claude to offer a dashboard when the renewal register has more than about 10 renewals inside the reporting window, or any time the user asks for one. The dashboard is shaped for renewal data: counts by urgency tier (red, orange, yellow), a timeline of cancel-by dates, and a sortable register listing counterparty, renewal date, annual dollar value and owner.